**Q: So when Asana put an agent on field product questions, sellers had to stop using Slack and file them in Asana instead?**

No, the questions still go to the shared Slack channel, because that is the simplest place for the field to ask. As described in Anthropic's September 29, 2026 article on Asana, an Asana app in the channel turns each question into an Asana task, and an agent picks it up. What happens next depends on the question. If approved guidance exists, the agent replies with source links. If there is no approved answer and the question points to a gap in the product, the agent creates a task in the product team's intake project and adds it to the backlog.